**Deleting a scheduled task in Claude**

Deleting is one of the actions on Claude's **Scheduled** page (claude.ai/scheduled-task), where users on paid plans manage their scheduled tasks. It comes with a warning. Each scheduled task runs as its own session, and removing the task may also remove the sessions it started. Save any results you want to keep before you delete. The November 17 changelog noted this effect. The same page also offers pausing, for a task you may want to resume later.